Sign in with Claude, announced by Anthropic in beta on December 16, 2026, is presented to plugin developers as a way to acquire new users. Anthropic says the feature reduces drop-offs at sign-up because it makes it easier for Claude users to try a product for the first time. The feature lets those users create an account with a supported plugin using their Claude account.